**`aws bedrock list-foundation-models` for Claude models**

`aws bedrock list-foundation-models` is an AWS CLI command that, with the options below, lists the Claude models available in a given Bedrock region. This usage appeared in the evaluation recorded in the Claude Cookbook retrieval augmented generation (RAG) guide, published July 2, 2024. The placeholder `<region>` has to be replaced with the desired region, for example `us-west-2`, before the command is run.

```bash
aws bedrock list-foundation-models --region=<region> --by-provider anthropic --query "modelSummaries[*].modelId"
```